An associate inherits a valuation spreadsheet and cannot tell which cells were typed in, which are calculated, or where any typed number came from.

The quality checklist of the `/comps` command, which builds a comparable company analysis in Anthropic's anthropics/financial-services repository, sets three spreadsheet conventions that address this, all checked before delivery. All formulas reference cells, with no hardcoded values, meaning no numbers typed directly into a formula. Every hardcoded input carries a cell comment giving its source. Color separates the two kinds of cell:

```
Blue = inputs, Black = formulas
```

In a workbook that meets the checklist, the associate can treat a blue revenue figure as an input and read its comment for the source, and can trace a black margin figure back through its cell references.